Claude Free, Pro, Max, and Ultra are the Claude consumer plans, and none of the four is covered by legacy zero data retention (Legacy ZDR). The exclusion follows the plan across every surface: Claude's web app, desktop app, mobile apps, and Claude Code are all outside the arrangement when a customer uses them on one of these plans. Claude Code is covered by Legacy ZDR in a different setup, namely when it uses API keys from an organization under Anthropic's Commercial Terms of Service.